`line_keys` is the single resource used by the Zoom Phone Line Keys APIs in their granular OAuth scopes. The `read` action gets line key position and settings information, `update` batch updates that information, and `delete` deletes a line key setting. The granular scopes reference in the partner-built Zoom plugin of anthropics/knowledge-work-plugins lists every one of these three scopes bare, with `:admin` and with `:master`. For reading, that gives:

```
phone:read:line_keys
phone:read:line_keys:admin
phone:read:line_keys:master
```